**Will a dream overwrite my memory store?**

*I've held off on the Claude API's Dreams API because I understood that a dream rewrites the memory store you give it. I don't want my original touched. Is that how it works?*

Not by default. A dream, the asynchronous job that reads a memory store and past sessions and produces a reorganized version, writes its result to a new memory store and makes no change to the input store.

The in-place behavior happens when `output_behavior` is set to `update_existing`. With that setting, the dream writes its result into the input memory store instead of a new one. To keep your original as it is, stay with the default. The Dreams API is in research preview, and its request and response shapes may change.